# Prompt Caching in the Claude API: The Basic Mechanism

Every request sent to Claude requires computational work to process its messages. Prompt caching saves that work so a later request can reuse it. The first request writes its processing to the cache, and follow-up requests read from the cache instead of processing the same content again. Those follow-up requests run faster and cost less. The benefit appears only when an application sends identical content repeatedly.

Time also limits the benefit. A cache entry lives for 5 minutes by default, so the repeated content has to be sent again within that window. Many applications resend content that often. For those that need more time, a 1-hour cache duration is available, and it carries a higher cache-write price.

The Claude Academy course "Building with the Claude API" teaches that work done on messages is not cached automatically. The developer has to mark a specific block in the request with a *cache breakpoint*, a marker that tells Claude where the cached portion ends. Claude then caches its processing of everything up to and including the marked block. Whatever comes after the breakpoint is processed in the normal way and is not cached.

Placement therefore decides how useful the cache is. The developer's job is to find the parts of a request that stay the same across many calls and to position breakpoints so that as much of that work as possible is reused, while the cache is invalidated as seldom as possible.